A self-hosted Claude Managed Agents server has its own database, and it starts empty. You can't import resources or past sessions from the hosted Claude Managed Agents service. Create your agents, skills, vault credentials, and memory stores again on your server, and then update the IDs in your client so that they refer to the new resources.